To keep an eye on an agent that reconciles invoices for a catering business, a developer wrote a loop that relists the run's events every few seconds. It shows progress, but he cannot step in when the agent needs a correction.

The `ant` CLI has a command for this in Claude Managed Agents. `ant beta:sessions connect` attaches a terminal to an existing session, which is one running task of an agent:

```sh
ant beta:sessions connect sesn_011CZkZAtmR3yMPDzynEDxu7
```

It loads the transcript so far and then follows it live. From the same view he can send a message, interrupt the agent, or allow or deny a tool call that is waiting for approval.

Two limits apply. The connection is read-only if the session is `terminated` or archived, so a finished run can be reviewed but not steered. The terminal view also needs an interactive terminal.